Gareth sets up Macs for a small games studio and does most of it from Terminal. On a new hire's machine, Claude Code Desktop reports that no simulators were found when Claude tries to launch their puzzle game.

The message comes from the iOS Simulator pane, the public beta view on macOS that streams a simulated iPhone or iPad beside the conversation. Xcode is present but has no iOS simulators to list, and the missing piece is the iOS simulator runtime. There are two manual ways to install it. One is to download the runtime from Xcode's settings. The other, which suits Gareth's habits, is a single command:

```bash
xcodebuild -downloadPlatform iOS
```

The pane also displays the setup steps and checks them off as each completes.